**Q: I thought prefixing a command with `!` in Claude Code just added its output to the context. Now Claude replies every time. How do I get the quiet behavior back?**

Your understanding matches older versions. Claude Code 2.1.186 (June 22, 2026) changed `!` bash commands so that they trigger Claude to respond to the output automatically. To keep the previous context-only behavior, add this to settings.json:

```json
{
  "respondToBashCommands": false
}
```

With that setting, the output of a `!` command goes into the context without prompting a response.

Bash mode, the name for `!` input, got another update soon after. Version 2.1.193 (June 25, 2026) added live file path autocomplete to it.